**Q: Do Class I devices always skip the 510(k) research in Anthropic's Clinical Trial Protocol skill?**

Not always. For a Class I device, the pathway decision (Step 2A.2) in the Clinical Trial Protocol skill from the anthropics/healthcare repository has Claude check exemption status first. An exempt device proceeds to Step 3, the FDA Guidance Search, without running the 510(k) track. A Class I device that is not exempt goes through the 510(k) Research Track (Step 2A.3b), the same track that Class II devices use to look for predicate devices in the FDA's 510(k) Database.